**`analyzeMany`**

`analyzeMany` is a function in `src/lib/analysis.ts` of the research-desk workshop, in Anthropic's cwc-workshops repository. It is the desk's bounded fan-out: a small worker pool over `analyzeTicker`, with a concurrency ceiling that the developer sets. Unlike the numbered TODO stubs, it ships already implemented. The Scorecards tab uses it from Act 3 onward, and the dispatch handler uses it in Act 5, which is when participants are asked to read it.